Before a report is started in a portfolio system that offers reports but no structured holdings, the advisor is to be asked for confirmation and told approximately what the report will include. While the run is under way, Claude is instructed to describe what is going on instead of staying quiet. The reason is that a report run starts a job in the portfolio system, which makes it different from a read such as a lookup. Anthropic's Claude for Financial Advisors plugin sets this out in `partials/rules/report-only-systems.md`.